**Q: One of our testers wants to use his personal Gmail for our Cyber Verification Program workspace. We hold Red Team Access. Is that OK?**

No. Under Red Team Access in Anthropic's Cyber Verification Program (CVP), Approved Users must sign in with accounts on your organization's domain. Approved Users are the people who personally perform or directly supervise the work the grant was approved for. Personal accounts and webmail accounts are not permitted, so a personal Gmail address fails the rule. Give the tester an account on your company domain and have him sign in with that account. He also has to sign in as himself, because shared sign-ins are prohibited at every CVP access level.